The clinical-trial-protocol skill in anthropics/healthcare provides a template renal toxicity table for preliminary protocols. Grade 2 creatinine elevation (1.5-3× baseline) continues treatment with weekly monitoring. Grade 3 (>3-6× baseline) is held until creatinine is ≤1.5× baseline or creatinine clearance (CrCl) is ≥50 mL/min, and then the dose is reduced one level. Grade 4 (>6× baseline or dialysis) means permanent discontinuation. Two further rows use CrCl directly: 30-50 mL/min reduces the dose by one level, and below 30 mL/min the action is hold or discontinue.